**True or false: five claims about workflow runs in Claude Managed Agents (beta)**

With dynamic workflows, the agent in a Managed Agents session starts *runs*, each announced by `workflow_run.created` and closed by `workflow_run.status_ended`. Judge each claim before reading the answer.

**1. "The client can wait for the run's ending notice on the stream."**
False. After `workflow_run.status_ended` the server gives the agent an ending notice, and the agent takes a turn on it. The events of that turn are visible, but the notice itself is not an event.

**2. "Every run that ends is followed by an agent turn."**
False. When a run ends because the session was archived or terminated, there is neither a notice nor a turn, and `session.status_terminated` comes next.

**3. "With an outcome defined, an evaluation can begin halfway through a running run."**
False. No evaluation starts while a run is running. The agent's turn on the ending notice is what can start one.

**4. "Interrupting the session finishes the work, since the run is no longer progressing."**
False. A run that the client's interrupt paused counts as open, and work with a paused run isn't done.

**5. "Status events help distinguish idle runs from running ones, with limits."**
True. When listing session events, include `workflow_run.status_running` and `workflow_run.status_idle` in the `types[]` filter alongside the created and ended types. Once an open run has a status event, its newest one says running or idle. The limits are that `workflow_run.status_running` is no proof that a thread is working, and that a run paused after an interrupt might still be reported as running. Claims 4 and 5 can therefore meet in one run: open, paused, and still shown as running.